**How one prompt becomes a tree of agents (Claude Agent SDK)**

One prompt sent through the Claude Agent SDK can end up involving many agents. The choice of when to delegate to a subagent (a separate agent instance for a subtask), and of how many to start, belongs to Claude. Those subagents can in turn start further subagents, which produces the tree shape. Every agent in the tree sends API requests of its own, and that spending is added to the query's `total_cost_usd`. The description applies to Python SDK v0.2.127 and TypeScript SDK v0.3.219 or later, which bundle Claude Code v2.1.219 or later.